**Listing project tag keys in the Claude API: which endpoint, what order, and can I still fetch an archived key?**

Two calls in the Claude API's beta Organization endpoints read the organization's project tag keys:

```
GET /v1/organizations/apps/project_tag_keys
GET /v1/organizations/apps/project_tag_keys/{project_tag_key_id}
```

The first lists the organization's tag keys and orders them newest first. The second retrieves a single tag key by its `project_tag_key_id`, and it returns the key whether it is archived or not. An archived key therefore remains retrievable as long as you have its ID to put in the path.